**Q: A teammate told me Claude Code wipes your login whenever the network drive fills up, so you suddenly get `Not logged in`. Is that still how it behaves?**

Your teammate is describing versions before v2.1.318. In those versions, when Claude Code saved its login file on a full network filesystem, it could replace a stored login that was still valid with an empty file, and later commands then reported `Not logged in`.

A full filesystem or quota still matters, though: with no room left, Claude Code can't save a new or renewed login to `.credentials.json`, so check for this when a request fails with `API Error: 401`. Free space on the filesystem holding `~/.claude` (or your `CLAUDE_CONFIG_DIR` directory), then run `/login` or `claude auth login`.